**Tuning the first connection of a Zoom RTMS bot**

A Zoom Real-Time Media Streams (RTMS) bot on a slow or congested network needs more tries at its first connection, while one that must notice failure quickly needs fewer. High latency calls for a longer pause between tries, and a local network with low latency allows a shorter one. That is the guidance in the RTMS bot example shipped with the partner-built Zoom plugin for Claude (repository anthropics/knowledge-work-plugins, `rtms` skill). The number of tries is `connection_max_attempts`, default 5, and the pause is `connection_retry_delay_ms`, default 5000 (5 seconds).

```javascript
connection_max_attempts:
    parseInt(process.env.RTMS_CONNECTION_MAX_ATTEMPTS) || 5,
connection_retry_delay_ms:
    parseInt(process.env.RTMS_CONNECTION_RETRY_DELAY_MS) || 5000,
```